# Design note: a diagnostics assistant built on programmatic tool calling

**Context.** The assistant uses `claude-opus-5-6` on the Claude API to inspect files and server logs. Its tools are exposed through programmatic tool calling, where Claude's Python code calls them inside a code execution container. This requires code execution tool version `code_execution_20260120` or later.

**Decision 1: offer a metadata tool plus two readers.** Code can select a tool according to what a previous tool returned, so we provide `get_file_info`, `read_full_file` and `read_file_summary`. A script can parse the metadata, take the full read below a size of 10000, and fall back to the summary otherwise:

```python
path = "/tmp/example.txt"
file_info = json.loads(await get_file_info({"path": path}))
if file_info["size"] < 10000:
    content = await read_full_file({"path": path})
else:
    content = await read_file_summary({"path": path})
print(content)
```

**Decision 2: let `fetch_logs` return the raw log.** The script can trim it, keeping lines with "ERROR" and printing a count followed by the final 10:

```python
server_id = "srv-01"
log_text = await fetch_logs({"server_id": server_id})
errors = [line for line in log_text.splitlines() if "ERROR" in line]
print(f"Found {len(errors)} errors")
for error in errors[-10:]:
    print(error)
```

**Decision 3: no `disable_parallel_tool_use: true`.** Our request template for direct tool use included it. The setting is unsupported with programmatic calling, so this assistant's requests leave it out.

**Decision 4: schemas without cycles.** A planned search tool takes filters that nest inside other filters, which we first modeled with a recursive `$ref`. Such a schema blocks programmatic calling. We can either expand the nesting to a fixed depth and describe deeper levels in the innermost `description`, or declare the nested property as `{"type": "object"}` with a `description` of the expected shape. We chose the plain object.